**I heard serverless platforms can't host the Claude apps gateway at all. Is Cloud Run out of the question?**

Cloud Run works. Lambda and Cloud Functions are the ones that don't, because the Claude apps gateway is a long-running HTTP server.

On Cloud Run, the gateway's `listen.port` default of `8080` already matches Cloud Run's default `PORT`, so you can leave it alone. Alternatively, set `port: ${PORT}`. Mount `gateway.yaml` as a secret volume.

Also set `min-instances: 1` on the service. That avoids a cold OpenID Connect (OIDC) discovery against your identity provider when the first request arrives.